**Decision guide: does the World Monitor plugin fit your question?**

World Monitor is a plugin offered in the Claude marketplace. Three checks help match a question to what its marketplace listing says it does.

**1. Is the topic one that World Monitor covers?**
The plugin supplies market snapshots, natural hazards, maritime chokepoints, armed conflict, country risk and world news briefs. A request for a roundup of international headlines matches world news briefs. A question about a narrow strait used by shipping matches maritime chokepoints, and one about the risk profile of a particular nation matches country risk.

**2. Do you want the information to come from a dedicated data service?**
All six categories are delivered from the World Monitor MCP server. An MCP (Model Context Protocol) server is a service that Claude can connect to for data or tools. The listing presents the plugin as a way to get global intelligence inside Claude that is source-backed, that is, supported by identified sources.

**3. Do you need to know the origin, age and limits of what you read?**
World Monitor comes with skills, meaning packaged instructions for how Claude carries out a task. The listing claims that these skills retain sources, observation times and data gaps in every answer. By that description, a reply about an armed conflict or a natural hazard would say where its information came from, when it was observed, and what is missing.

When a question falls within one of the six categories and calls for attribution, timing and stated gaps, it lines up with what the World Monitor listing describes.